The onboarding checklist at a wine-cellar inventory company has two open items: "get credentials so the website accepts Claude accounts" and "get credentials so the connector accepts Claude accounts." The connector is the integration that people add inside Claude to look up their bottles.

Both items close with one action. Signing in with Claude, a beta feature of Claude Platform, asks the developer to register the product as one OAuth app, and that registration supplies a client ID. The connector uses this OAuth app, and so does the company's own app or website. A second registration isn't part of the setup. The developer merges the checklist items, registers once, and builds the connector sign-up and the website login on the same app. Endpoints, parameters, and behavior can change during the beta.